How much of the Amazon S3 setup file for Enterprise Frontier Safeguards (beta) can you customize? A single value: the expiry period for Safety Case files and team responses, called `ReviewExpiryDays` in CloudFormation and `review_expiry_days` in Terraform. The rest deserves a review before you run anything, since all actions and conditions in every role's policy are written out there. Either version of the file comes from the **Create in AWS** step.